A real-estate brochure generator bundles layout instructions, fonts and sample floor plans for Claude. The developer's zip file weighs 12 MB and seems comfortably small, but the folder it came from holds 45 MB.

That bundle is too large to upload as a custom Agent Skill on the Claude API. A custom Skill is a directory with a `SKILL.md` file plus scripts and resources, and its total upload size must be under 30 MB. The size is measured uncompressed, so the 45 MB figure is the one that counts, and tighter compression doesn't help. The limit covers the total upload, whether it is sent as a zip archive or as individual file objects. The developer needs to remove or shrink files until the uncompressed contents of the folder add up to less than 30 MB.